Two administrators at a trucking firm both use Paycor, but they hold different roles. The operations director asks whether connecting Claude to Paycor would give both of them the same answers and the same things to do.

For the Paycor WISE Assistant plugin, the outcome depends on who is asking and how the company is set up. The plugin links Claude to Paycor's workforce intelligence experience, and its responses and available actions reflect the user's Paycor account and role, permissions, company configuration, and enabled services. The listing in the Claude marketplace presents this under the heading "Maintain appropriate controls."

The director therefore has those factors to look at. Account, role and permissions can differ between the two administrators, while company configuration and enabled services also shape the result. These factors apply to the answers that the plugin returns and also to the actions that it makes available.